An orchestra's IT developer is adding three labels to an operations channel bot: collection added, collection changed and collection removed. The collections are the plugin marketplaces in the orchestra's Claude Enterprise organization.

Each label matches an event on the Compliance API Activity Feed:

- `marketplace_created` fires when the first upload creates the library marketplace.
- `marketplace_updated` fires when a marketplace's default installation setting (who can use its plugins by default) changes, or when an administrator or owner starts a synchronization in claude.ai.
- `marketplace_deleted` fires when a marketplace is deleted in claude.ai together with its plugins.

The "changed" message should not claim that access moved, because a synchronization may be the cause. The "removed" message should say that the plugins went too, since this one event covers them all and no per-plugin events follow.